**Agent Battle troubleshooting: a decision guide for hosts**

Agent Battle is Anthropic's Claude Managed Agents workshop in the `anthropics/cwc-workshops` repository, where participants' Minecraft bots connect to an event server at `EVENT_URL`. The remedies here come from the presenter runbook, `HOST.md`, and run from the narrowest fault to the widest.

**Is one person affected?** A participant who is stuck in setup, or whose leaderboard row never appears, types `/cwc-fix` in Claude Code. A missing row usually traces to a dead bot or a wrong `PARTICIPANT` name. A bot marked disconnected in the `/admin` panel reconnects automatically; only if it stays down for more than 1 minute does its owner run:

```bash
./setup.sh --restart
```

**Is the timing wrong?** If the scoring window (the period in which scores count) was opened too early or too late, click **Open window** again and the clock restarts from now. Scores posted before the new window started are dropped.

**Has the projector's cast view stopped updating?** Refresh the browser tab. If it still fails, check `EVENT_URL/api/config`.

**Does that endpoint fail to respond?** Restart the service from the hosting dashboard. On Fly, use the web UI button or:

```bash
fly apps restart <app>
```

Bots reconnect within seconds, and scores are not lost, because a snapshot is kept on disk or volume.

**Is the whole platform region out?** As a last resort, clone the repo on any machine and run `./host.sh`, which prints a new quick-tunnel `EVENT_URL`. Put it in `.env.event` and push, then have participants run:

```bash
git pull && ./setup.sh --restart
```